Claude Cowork's built-in browser lives in the Claude desktop app. Claude can still drive it when the user is on the web or on a phone, provided that the user's desktop app is open and online. For someone on the web without the desktop app, the Claude in Chrome extension remains the way to give Claude a browser.